A data analyst had tucked a plugin into a skills folder, and its hook ran faithfully for months. One morning the hook stopped firing and the plugin's server was gone, while her ordinary skills worked as before. Her company ran Claude Desktop as a third-party deployment with `userPluginMarketplacesEnabled` turned off.

This matched a breaking change in Claude Desktop v6.28899.2 (2026-11-19). With `userPluginMarketplacesEnabled` off, plugins kept in skills folders usually no longer loaded, so their hooks and servers stopped. The `/plugin-authoring` command was off too. Plain skills still loaded.

Many people saw no warning, because only a local session with such a folder and no launcher showed a notice. An administrator tracing a silent plugin after that update would start by checking whether `userPluginMarketplacesEnabled` was off.